**We depend on an MCP server that another team redeploys constantly. Can I stop their tool changes from hitting Claude halfway through a chat?**

Yes, by pinning the server's tool list, a beta capability of the MCP connector (the Messages API feature for calling tools on remote Model Context Protocol servers). Any MCP server is free to change its tools at any time. When your request carries the `mcp-client-2026-09-15` or `mcp-client-2026-11-21` beta header, the API records the list of tools that each server returns, and you can pin that list.

With a pinned list, the other team's changes don't alter what Claude receives partway through a conversation. The older `mcp-client-2025-11-20` header has no pinned tool lists, so move to one of the two newer headers that your platform accepts, and send only one.